**Asking what could go wrong**

"What could go wrong" and "what are the risks" are questions about operational risk, and so are requests that mention a "risk register" or a "risk assessment". Each of the four phrases is a listed trigger for a Claude plugin skill whose work has three parts: identifying operational risks, assessing them, and mitigating them. The Operations plugin in the Claude marketplace provides it under the name `risk-assessment`.